Marcus wrote string-splitting code to pull a city name and a number of days out of Claude's replies in his travel app. It breaks whenever the wording changes.

Structured output in Claude for Foundation Models replaces that parser. The Swift package is in beta and targets the OS 27 betas of Apple's Foundation Models framework. Marcus annotates a type with `@Generable`, describes its properties with `@Guide(description:)`, and requests it with `generating:` on his `LanguageModelSession`:

```swift
@Generable
struct Trip {
  @Guide(description: "Destination city") var destination: String
  @Guide(description: "Length in days") var days: Int
}

let response = try await session.respond(to: "Plan a trip to Tokyo.", generating: Trip.self)
print(response.content.destination)
```

The result in `response.content` is a `Trip` value with typed fields. The feature requires a model whose capabilities include structured output. All compiled-in model constants, such as `.sonnet5` and `.opus5_5`, include it.